Priya manages the virtual machines for a small online bookshop, and those machines run on Google's cloud. She already works with Claude every day and wonders whether there is a ready-made way to link it to that compute environment instead of building a connection herself.

There is one in the Claude marketplace. Among its plugins is Google Compute Engine, found at claude.com/marketplace/plugins/google-compute-engine. The listing describes it in one line: "MCP server for Google Compute Engine". An MCP server is a server that offers a set of named tools for Claude to use. The page carries an "Add to Claude" link, which opens in a new tab, so Priya can start from that listing to add the Google Compute Engine plugin to Claude.